**Questions and answers about the ThoughtSpot Spotter plugin**

*Which tools come with Spotter?*
Five tools, or named operations, appear on Spotter's page in the Claude marketplace. In the order given, they are `check_connectivity`, `create_analysis_session`, `send_session_message`, `get_session_updates` and `create_dashboard`.

*Who makes it, and where is it listed?*
The company behind Spotter is ThoughtSpot. The plugin appears under the name ThoughtSpot Spotter in the Claude marketplace, at the address claude.com/marketplace/plugins/thoughtspot-spotter, where an "Add to Claude" link accompanies the description.

*How does the listing summarize the product in one line?*
The tagline reads "Your AI data analyst, from question to trusted insights."

*Is Spotter aimed only at data specialists?*
According to the marketplace description, it is not. Business teams are named together with data teams as the people it helps, and the listing speaks of "enabling everyone to use data to drive the business forward."

*What scale of question is it meant for?*
The listing describes a span "from everyday data questions to high-level strategic analyses," so routine questions and strategic work both fall within what it says Spotter covers.

*What does the listing claim about the results?*
It says that teams using Spotter get answers and insights they can trust, validate and act on. Those three verbs come from the listing itself, and the first of them echoes the "trusted insights" of the tagline.